A custom skill for Claude Managed Agents (beta) is a directory that holds a `SKILL.md` file along with any supporting files. You upload it to your workspace in either of two forms: a zip archive or individual files. The create operation returns a `skill_*` ID, and that ID is what you reference when attaching the skill to an agent.